A Claude API request that supplies at least one tool in `tools` is charged for some tokens that the developer never wrote. How many depends on two things: the model, and whether `tool_choice` is `auto`/`none` or `any`/`tool`. The overhead is 0 tokens when the request has no `tools` and the tool choice is `none`. These tokens, billed on top of ordinary input and output, come from the tool use system prompt, which the API inserts automatically so that the model can use tools.